Two different IDs appear when a script written by Claude requests one of your tools through the Claude API. The `toolu_...` value identifies the tool request itself, and the `srvtoolu_...` value points back to the code execution (`server_tool_use`) call whose code made it.

```json
{
  "type": "tool_use",
  "id": "toolu_def456",
  "name": "query_database",
  "input": { "sql": "<sql>" },
  "caller": {
    "type": "code_execution_20260120",
    "tool_id": "srvtoolu_abc123"
  }
}
```

The link to the script is the `tool_id` field of the `caller` object, which the `tool_use` block carries alongside `id`, `name` and `input` in programmatic tool calling (code execution version `code_execution_20260120` or later).